A production run can pass inspection on every part and still be on its way out of specification. Suppose the final forty measurements all lie above the centreline and show a trend: checking parts one at a time would never reveal it, and the finding differs from one defective part. Detecting this in-spec but departing process is the point of statistical process control (SPC), according to the root-cause-capa skill that ships in the Claude for Manufacturing plugin from Anthropic.